A Cowork project holds six items, and each can be changed after the project is created. **Description** says what the project is for. **Folders** are one or more local folders Claude can read and write in the project's sessions. **Instructions** are standing guidance for every session. **Links** are reference URLs, such as documents, dashboards and repositories, that Claude can consult. **Projects from Chat** are projects made in Chat (claude.ai) whose knowledge the Cowork project can draw on. **Memory** is a project-scoped store that persists across sessions.